Budget updates on an existing Claude Managed Agents session come in exactly two kinds. One changes the cap held in `max_list_cost`, whose amount is in cents and must be strictly greater than the list cost already consumed. The other removes the budget altogether with `budget: null`. Removal cannot be undone, because a removed budget can never be added back to that session. Whenever the session should remain capped, changing the cap is the update to choose.